**Q: I'm moving a Zoom RTMS app from 720p to 1080p. If I remember right, `resolution: 3` in `setVideoParams` is full HD. Is that correct?**

Yes, 3 is FHD (1080p). The `resolution` field of `setVideoParams` in the `@zoom/rtms` SDK takes a numeric code, and the RTMS SDK quickstart in the partner-built Zoom plugin lists four of them: 1 is SD (480p), 2 is HD (720p), 3 is FHD (1080p) and 4 is QHD (1440p). The quickstart's example uses 2, so switching it to 1080p changes one value:

```javascript
client.setVideoParams({
  contentType: 3,    // RAW_VIDEO
  codec: 7,          // H.264
  resolution: 3,     // FHD (1080p)
  fps: 25,
  dataOpt: 3         // Single active speaker
});
```

QHD at 1440p, code 4, is the highest resolution in that list.